**Questions Engineers Ask About the October 2026 Claude Security Beta**

*What did Anthropic announce?* In a Claude changelog entry dated October 21, 2026, Anthropic described a beta of Claude Security that continues scanning while code changes. It follows repositories, keeps track of findings (the issues its scans identify) until they are fixed, and links to other tools through an API and MCP.

*Does someone still have to kick off each scan?* No. The earlier pattern, in which Claude Security waited for a person to start a scan, no longer applies in this version. It follows the repositories on its own as the code changes.

*What happens after a finding appears?* Claude Security stays on it until it is fixed.

*Can a team influence which findings count?* Anthropic says the context a team contributes helps Claude Security work out what matters.

*How do findings reach the tools a team already uses?* Through an API. For people working in claude.ai or Claude Code, Claude Security is available there as an MCP connector.

*How does a team get access?* The version is in public beta for Claude Enterprise customers, and an admin has to enable it from the admin console.

*Is there any credit for trying it?* Anthropic offered organizations free usage credits of up to $25,000 per month for two months, applying to usage through December 31, 2026. The offer's full terms govern the details.